**An Owner generated a setup token for our Claude Enterprise MCP tunnel before we decided to issue the server certificate ourselves. Can I just ignore it and clean up after deploying?**

Deal with it first. When you use your own certificates, meaning either "Your own CA" or "Your own server certificate", and the tunnel already has a setup token, two things come before any certificate work: revoke the setup token, and check the tunnel's certificate authorities (CAs).

A setup token is the Owner-created token that lets the stack's setup component add a CA to the tunnel through the tunnel certificate API, which is in beta. After the revocation and the check, go back to setting up the certificates, and skip the revoke step when you reach it later.